Two requests can carry the same default-valued sampling field and get different outcomes on Claude API version `2023-06-01`. Sent to Claude Haiku 5.5, Claude Sonnet 5, Claude Sonnet 5.5 or Claude Sonnet 5.6, it is not rejected, because those models object only when the value differs from the default. Sent to Opus 4.7 or a later Opus model, it returns a 400, since presence alone is refused. The fields in question are `temperature`, `top_p` and `top_k`.